# How to replace a forced tool call on a Claude model that rejects it

Forced tool use means setting `tool_choice` to `{"type": "any"}` or to `{"type": "tool", "name": "..."}`. Some Claude models don't support it and return a 400 `invalid_request_error` for either value.

## 1. Confirm which tool error you have

A `tool_choice` problem reads:

```text
tool_choice: type "tool" and "any" are not supported for this model.
```

A message containing `does not support tool types` is a separate problem. The Claude API sends that one for any Anthropic-defined tool type the model doesn't support, and it lists the accepted types after `Did you mean one of`. Fix it by changing the tool type.

## 2. Find every request that forces a tool

Look at token counting calls as well as message calls. The token counting endpoint rejects `any` and `tool` on these models too.

## 3. Switch to `auto`

These models accept `auto`, which is the default, and `none`. Use `auto` when replacing a forced call:

```json
{
  "tool_choice": {"type": "auto"},
  "messages": [
    {"role": "user", "content": "Use the lookup_order tool to find order 4417."}
  ]
}
```

## 4. Recover the behavior that forcing gave you

- If the aim was to steer Claude to a tool, name the tool in a `user` message as above, and have your code check that Claude called it.
- If the aim was tool inputs that are valid against the schema, turn to strict tool use.
- If the tool existed only to get the reply in a fixed JSON shape, use structured outputs for the response itself.